An ID such as `apikey_01BcDeFgHjKmNpQrStUvWxYz`, with its `apikey_` prefix, next to `"type": "api_key"` is how an API key record looks in Anthropic's Admin API example. The same record shows `"name": "Developer Key"`, `"key_type": "user"` and `"status": "active"`. Note that `type` and `key_type` are separate fields with different values. These sample values belong to the `APIKey` object returned by the Retrieve API Key endpoint, `GET /v1/organizations/api_keys/{api_key_id}`, which requires an Admin API key.